**createProcessor, addProcessor and removeProcessor (Zoom Video SDK for Web)**

`createProcessor(params)` creates a processor and returns `Promise<Processor>`. `addProcessor(processor)` adds it and `removeProcessor(processor)` removes it, and each of those returns `Promise<"">`, a promise of an empty string. They are methods of `Stream`, the media object in the Zoom Video SDK for Web. Support is reported by three boolean methods: `isSupportVideoProcessor()`, `isSupportAudioProcessor()` and `isSupportShareProcessor()`.

```typescript
const processor = await stream.createProcessor(params);
await stream.addProcessor(processor);
await stream.removeProcessor(processor);
```